**`<a:srgbClr val="FFFFFF"/>` in run properties**

`<a:srgbClr val="FFFFFF"/>`, wrapped in `<a:solidFill>` and nested inside a run's `<a:rPr>` element, turns PowerPoint text white. The XML reference of the pitch-deck skill, which belongs to the Pitch Agent plugin in anthropics/financial-services, shows this pattern for text on dark or colored backgrounds. In its example, `<a:rPr>` also carries the attributes `sz="1000" b="1" i="1"`.

```xml
<a:r>
  <a:rPr lang="en-US" sz="1000" b="1" i="1" dirty="0">
    <a:solidFill>
      <a:srgbClr val="FFFFFF"/>
    </a:solidFill>
  </a:rPr>
  <a:t>White text on colored background</a:t>
</a:r>
```